`client.beta().sessions().events().streamStreaming(session.id())` is the Anthropic Java SDK call that opens a live feed of events for a Claude Managed Agents session. The events arrive over SSE (server-sent events). The method sits under the SDK's `beta()` namespace and takes the ID of an existing session. Its return value is opened as the resource of a try-with-resources block, and the event-handling code goes inside that block.

```java
try (var stream = client.beta().sessions().events().streamStreaming(session.id())) {
    // send the user message, then handle events from stream
}
```